**Remove Slack Channel does not keep Claude out**

Remove Slack Channel in the beta Claude Tag API is not a block on Claude using a Slack channel.

```
DELETE /v1/organizations/claude_tag/slack_channels/{id}
```

Removal deletes all of the channel's stored settings, and that includes the channel's own `enabled: false`. With that value gone, the channel inherits its settings again. Claude's next use of the channel can then set it up for Claude Tag anew, and the channel receives a new identifier.